**My transcript loop matches `.text` first and checks for tool calls in the `else`. The web searches never show up. Why?**

The order is the problem. In Claude for Foundation Models (Swift, beta, OS 27 betas), each server tool call inside a `Transcript.Response` entry is an empty text segment, so your `.text` branch swallows it. Ask `claudeServerToolActivity(for:)` first. It returns a `ClaudeServerToolActivity` for a server tool call and `nil` for all other segments:

```swift
for case .response(let entry) in session.transcript {
  for segment in entry.segments {
    if let activity = entry.claudeServerToolActivity(for: segment) {
      if case .webSearch(let search) = activity.content { print("Searched for \(search.query)") }
    } else if case .text(let text) = segment {
      print(text.content)
    }
  }
}
```

This prints searches and text in the order in which they occurred in the response.